**When `isPlaced` comes back `false` at 500 rows**

A Claude Code mod that already holds 500 placed rows in a conversation can't add one under a new `id`. The attempt resolves with a result that the mod can inspect:

```js
{ isPlaced: false, reason: 'a plugin holds at most 500 placed rows' }
```

The count is per mod, per conversation, and covers the rows held at the same time. The method that returns this result is `$.ui.place`.